The automated sync of a deployment tool such as Argo CD works against a Kubernetes redeploy of an old self-hosted Claude Managed Agents release. It can undo the changes you make and restart the components you stop. Switch it off before you begin replacing the release. Two conditions must both hold before it goes back on: everything is running again, and the tool's source matches what you deployed.